Code with Claude: Extended was the second day that Anthropic added to its Code with Claude event; the London edition was dated 20 May 2026. Anthropic said that demand to attend Code with Claude in person far exceeded its expectations. The extra day, reserved for independent developers and early-stage founders, was intended to give more people access to the event experience.